**Q: I administer Claude Code for our organization. If I set a variable in managed settings, can a repo's `.claude/settings.json` override it? And can a project set any variable it wants?**

No on both counts. When several settings files define the same variable under `env`, Claude Code follows settings precedence, and an entry in managed settings (the ones an admin deploys for the whole organization) overrides that variable in user or project settings.

Project settings (`.claude/settings.json`) and local settings (`.claude/settings.local.json`) are also unable to set certain variables. `CLAUDE_CONFIG_DIR` and the OpenTelemetry exporter variables are examples. One exception exists for OpenTelemetry: certain off values still apply when they come from those files.